An engineer at a podcast-production company has prepared a Kubernetes cluster and saved the chart settings in `cma-values.yaml`. The goal is a separate sandbox for each Claude Managed Agents (beta) session that processes an episode's show notes. What remains is finding where Anthropic's chart lives and getting it onto the cluster.

The chart is `cma-sandboxes`, published in an OCI registry. This command installs version 0.1.2 as a release named `cma` in the `cma` namespace:

```bash
helm install cma \
  oci://us-docker.pkg.dev/anthropic-public-registry/sandboxes/charts/cma-sandboxes \
  --version 0.1.2 \
  --namespace cma \
  -f cma-values.yaml \
  --wait
```

One step follows the install: the preflight check. The chart's install guide, the README in the `sandboxes/kubernetes` directory of the `anthropics/anthropic-cli` repository on GitHub, describes how to run it.